**How large was the context that got compacted?**

With default settings, a context that the Claude API's beta Messages endpoint compacts had grown to 150,000 tokens or more. It may have gone past that figure by the output and tool results of its final iteration. The number is the default value of the input-token trigger for compaction, and it changes if the trigger is configured differently. Whenever that kind of trigger applies, a `compaction` entry in `usage.iterations` marks the closing of a context that met or passed the threshold.